A cache read of thinking blocks on the Claude API counts as input tokens. The developer doesn't see that earlier reasoning again, but it is still part of what the request reads from the prompt cache. Timing matters for these reads too. A task with long thinking can run past the 5-minute cache, and the 1-hour cache duration keeps hits across such tasks.